**Q: After years of selling, my hunch is that the "I'm going to stop emailing you now" note pulls more answers than the follow-ups before it. Does the outreach-composer skill in Anthropic's Small Business plugin agree?**

Yes, your hunch matches the skill's guidance. In its cold outreach sequence, the fourth and final message is a close-out sent on day +21, with a 40-word ceiling. The skill says a clean "I'll leave it here, reach out anytime" gets more replies than any of the middle touches, and it gives the reason: the message removes the pressure. The close-out tells the prospect that you will stop and leaves the door open for them to get in touch.